**`$ARGUMENTS` in a Claude Code skill**

`$ARGUMENTS` is a placeholder in a skill's content that Claude Code replaces with whatever follows the skill name. Both you and Claude can pass arguments when invoking a skill. This skill uses the placeholder for an issue number:

```yaml
---
name: fix-issue
description: Fix a GitHub issue
disable-model-invocation: true
---

Fix GitHub issue $ARGUMENTS following our coding standards.
```

Running `/fix-issue 123` gives Claude `Fix GitHub issue 123 following our coding standards...`